**From a list of urgent emails to ready drafts**

Once an inbox triage has shown which messages are urgent, the replies still have to be written. A follow-up prompt to Claude can cover that step, provided it specifies which emails need a response and the purpose of each one, such as confirming a delivery date for Finance or approving an access request for IT. Claude draws on the thread itself and on related documents to produce the text. Getting the drafts into the mailbox is the user's step: they copy them over from Claude.